A lead engineer at a logistics company is tired of security findings losing their background as they pass from one step to the next. By the time a bug reaches the person who must fix it, the reasons it was flagged and confirmed are gone. Anthropic's cybersecurity solutions page describes an approach it calls securing source code end to end. Claude runs five stages on a codebase as one continuous loop: threat modeling, discovery, verification, triage, and patching. According to Anthropic, Claude carries context across every stage, so each finding arrives at the fix with its full history. For this engineer, that means the patching step starts from what the earlier stages established about the flaw. Anthropic points readers to its blog post "Using LLMs to secure source code," dated May 27, 2026.